An engineer on a museum audio-guide generator has configured federation for the service account that sends customer-billed requests. Her SDK script still isn't authenticating through federation. Her shell profile exports an API key from an older project, and she exported an access token earlier for some cURL tests.

Those leftover variables explain it. In Linked billing, in beta on the Claude API, SDK and CLI code authenticates as the operator service account, the developer's own sending identity, through federation settings. `ANTHROPIC_AUTH_TOKEN` and `ANTHROPIC_API_KEY` each take priority over federation, so either one alone is enough to override it. She clears both wherever SDK or CLI code runs:

```bash
unset ANTHROPIC_AUTH_TOKEN
unset ANTHROPIC_API_KEY
```

`ANTHROPIC_AUTH_TOKEN` still has a use, since cURL requests to the Claude API read the service account's access token from it. She sets it only in the environment where those cURL requests run.